**Q: Deviation reporting in Anthropic's clinical-trial-protocol skill: who gets told, and how fast?**

The sponsor hears about every protocol deviation under the guidance in this skill from the anthropics/healthcare repository. Timing depends on the class. Major deviations, meaning those that affect participant safety, rights or welfare, or data integrity or study results, are reported to the sponsor immediately, within 24 hours. Minor deviations are reported routinely, along with data transmission.

Major deviations also go to the Institutional Review Board (IRB). That report follows the IRB's own requirements, and the skill describes the timing as typically within 5-10 days. For documentation, the site maintains a deviation log. These rules go into Section 10.10 of the preliminary protocol that the skill drafts.